**My parser assumes exactly one thinking block per Claude response. It crashed once server tools ran. What shapes should it handle?**

Drop the assumption of exactly one. A Messages API response can have no thinking blocks, a single one, or several in a row. Each block holds either reasoning or one progress update.

When Claude thinks, those blocks come first in `content`, ahead of `text` and `tool_use` blocks. Server tools add a further case: more thinking blocks can follow a tool result inside the same response. Walk the whole `content` list and handle each block by its type, including `redacted_thinking`, which has encrypted data and no text.